A platform team responsible for both a research child organization and a production child organization may wonder whether each needs its own credential before its Access Transparency events can be checked for removal or alteration. It does not. Both transparency logs (a beta feature of Anthropic's Compliance API) can be read and verified with one parent-organization key, provided that each child organization is enrolled. A child that is not enrolled falls outside this arrangement. The shared key does not combine the work, since every child still gets a separate verification with its own state.